Newsletter emails kept going out after a marketer pressed Stop in a campaign assistant. The developer had recorded in the conversation that the send job failed and assumed this would halt the queue.

The send job is an async tool call on the Claude Messages API: the app answered it immediately with `status: "running"` while its own worker delivered the mail. A `failed` `tool_result` only tells Claude that the call has ended. It doesn't stop the work itself. The application runs that work, and the API reads a call's state only from the conversation.

The Stop handler therefore needs two actions. It halts the mail worker in the application's own code. It also adds a `failed` result to `messages`, with `content` that begins with the job ID, includes any unsent output, and ends with `This tool call was stopped before it finished. Its outcome is unknown.`